`--forward-subagent-text` gained nested subagent forwarding in Claude Code 2.1.219, released July 24, 2026. When the flag was set, stream-json output included subagents spawned at depth 2 or deeper, meaning subagents started by other subagents. Each forwarded subagent was keyed by the `tool_use` id of the Agent call that spawned it.